A bus-timetable planner reruns every failed sandbox call immediately, three times over. Some failures clear up, while others fail identically and waste minutes.

The `error_code` in the code execution tool's result tells these cases apart. Three codes concern time and availability, and both sub-tools (`bash_code_execution` and `text_editor_code_execution`) can return them:

| Code | Meaning |
| --- | --- |
| `execution_time_exceeded` | The call ran past the maximum execution time |
| `too_many_requests` | The rate limit for tool usage was exceeded |
| `unavailable` | The tool is temporarily unavailable |

The planner can retry later on `unavailable`, slow its pace on `too_many_requests`, and ask Claude for smaller steps on `execution_time_exceeded`. Programmatic tool calling adds a limit: each REPL cell has 90 seconds of wall-clock time. That feature needs `code_execution_20260120` or later and isn't available on Claude Haiku 4.5.